**File store contents: outside the database, unencrypted by the server**

The file store of a self-hosted Claude Managed Agents server, a bucket or a directory, is where the contents of each file from the preview Files API are kept. Two consequences follow for the operator. Database backups omit those contents, so the store requires a backup of its own. The server applies no encryption to them, so encrypting the store is also the operator's job.